How much code must change when a Claude API application leaves Claude Opus 4.7 for the next Opus? Only the model ID, followed by a round of prompt re-tuning. Requests valid on 4.7 already use adaptive thinking only and already omit `budget_tokens` and sampling parameters, and the newer model expects that same shape, so nothing new breaks. The ID to swap in is `claude-opus-4-8`, which names Claude Opus 4.8.